**Design note: prompt caching and message threads in a long Claude API conversation**

*Context.* Our agent makes many calls over one growing conversation. We want to reduce time to first token (TTFT), the wait before a response begins.

*What caching covers.* A prompt cache read lets the call skip reprocessing of the cached prefix, and TTFT drops on each call that gets such a read.

*What caching leaves.* The request is as large as ever. The client uploads the entire conversation on every call, and the API handles all of it again before the model starts.

*What a message thread adds.* With a message thread, set up through the request's `thread` field, every call after the conversation's first sends only its new messages. The model still reads the whole conversation and a thread caches nothing, so we will measure it on top of caching, with caching on in both versions.

*Changing instructions.* To protect the cache, we will not rewrite `system` once a conversation is under way. New instructions will be appended as a mid-conversation system message. A thread also holds part of the request fixed and clashes with an edit to `system`, and we will check each feature we use against the thread's field rules and unsupported features.

*The idle gap.* Users see the first request after a quiet spell, so pre-warming the cache is a candidate. A longer cache duration and keep-alive requests serve the same gap. Each of the three is billed, and the proposal will list its cost beside the seconds saved.